**Finding leads across CRMs in the Small Business plugin**

To pull leads, a skill in Anthropic's Small Business plugin has to know how each CRM models them. Salesforce keeps a lead's row after conversion, so the skill reads `Lead` with `IsConverted = false` to leave those rows out. Zoho CRM stores leads in their own `Leads` module, while HubSpot treats them as Contacts whose `lifecyclestage` is `Lead` or `MQL`. For Monday.com, which lacks a lead object, the crm-autopilot skill describes how a board serves as the CRM. The field mapping in `crm-of-record.md` labels this set of records the lead pool.